"The AI Investment Firm", a guide from Anthropic, names reconciliation as the usual place to start when an investment firm brings AI agents into middle-office operations. Reconciliation here means matching positions, trades and cash across records and investigating the breaks, or mismatches, that remain. It is the first of the four main operations use cases the guide lists.